**How `/logout` in another terminal affects Remote Control**

Running `/logout` in one terminal can end a Remote Control connection that a Claude Code session holds in another terminal on the same machine. Signing out leaves no saved claude.ai login, and that login is what Claude Code needs to renew the connection's short-lived credentials. Remote Control stops while the local session goes on. Claude Code v2.1.238 and later describe a sign-out on the machine with this line: `Remote Control disconnected — Signed out of Claude — run /login, then /remote-control`.